**Q: What exactly is the Claude Code `/diff` pane comparing my files against? Can I make it show everything since I branched?**

There are three comparison bases for the working tree. The default is HEAD split at the session's start. The second is plain HEAD. The third, the merge-base with the default branch, is the one that fits your question.

For the default, the start is the one that the engine gives in `$.session.usage()`, so a resumed session keeps its first start and `/clear` begins anew. Your choice of base is kept per repository in the plugin's store. Whenever the base is something other than the session's, the base line under the pane's header names it.